On Kubernetes, a self-hosted Claude Managed Agents server that uses `oauth_exchange` to get short-lived model gateway tokens may need a client certificate, its key, and a client secret as files. Store them in a Secret. In the server's settings, the paths in `cert_file`, `key_file`, and `secret_file` should lead to those files beneath `/run/cma-server/extension-files/`. The chart value that connects the Secret to the server is `server.extensionFiles.secretName`, which you set to the Secret's name.